**Gateway preparation for Claude Code in the terminal**

Gateway preparation applies when the Enterprise Admin Console's **Connection** page uses a gateway, or an Amazon Bedrock proxy (a non-Bedrock server entered as the **Bedrock base URL**) with **Identity provider sign-in (OIDC)**. It has two steps. First, if developers sign in through the identity provider, the admin registers the redirect URI for the terminal. Second, if the sign-in flow is `broker`, the admin allows browser sign-in, because Claude Code in the terminal can't use the gateway or proxy until then. The last step of allowing browser sign-in, **Turn on both switches**, is left until sign-in from Claude Code is turned on.